# How to prepare a Claude Enterprise rollout: owners, intake, companion

These steps come from Claude Academy's course on deploying Claude Enterprise. Complete them before making any of the rollout decisions (Structure & Identity, Access, Governance, Spend and Visibility).

**Step 1: Download the work-along companion.** The companion is a rollout plan that you fill in lesson by lesson. It comes in two formats, an editable Word document and a fillable PDF, and both contain the same plan.

**Step 2: Put a name beside every decision.** Do this first, since an unowned decision is among the fastest routes to a stalled rollout. The course pairs each decision with the characteristics to look for in its owner, such as "can commit budget" for Spend. Treat that pairing as guidance about who should be involved and not as a rule.

**Step 3: Fill any gap.** When nobody obviously owns a decision, take its list of required characteristics to the person who runs the closest function. Ask them who should grow into the responsibility.

**Step 4: Run the intake questionnaire.** This interactive widget asks about four things:

- your company's shape
- your directory
- your regulated work
- your mandate

**Step 5: Read the flags.** The result marks the decisions that need extra attention at your company and gives a reason for each flag. You do not need to sort the output, because the decisions already appear in the order in which they have to be made.

**Step 6: Record the result.** Copy the intake result into the companion, in the part labeled Lesson 2.